**`/events/stream` is a session-level path only**

`/events/stream` exists in Claude Managed Agents (beta) only directly under a session. It does not appear under a thread, so `/threads/{thread_id}/events/stream` is not an endpoint. A session thread's stream uses a shorter ending, `/threads/{thread_id}/stream`. The two valid stream endpoints are:

```text
GET /v1/sessions/{session_id}/events/stream
GET /v1/sessions/{session_id}/threads/{thread_id}/stream
```